A developer of a sales-automation agent has pasted an internal password into the system prompt as a shortcut, and one tool returns the vendor's private pricing rules. A client that uses the agent is about to hold its own storage bucket. The developer reasons that nothing is exposed so long as no request is ever flagged.

Enterprise Frontier Safeguards (EFS) on Claude Platform carries a warning for this case. A customer who both holds the bucket and sends requests might infer text that the platform adds to those requests, even when no Safety Case exists. A Safety Case is the EFS record that the customer's team reviews. The text at risk includes the system prompt, tool definitions and tool results. The developer should keep secrets out of all three, which means removing the password from the system prompt and the private rules from the tool's results.